Interaction shape sets a limit on what any eval can detect, as Claude Platform's eval health checklist points out. The term covers whether cases are single-turn, long multi-turn or agentic. A single-turn eval does not capture effects that appear only in long multi-turn or agentic settings, and the limit also holds in reverse. Where the eval's shape obviously differs from production, that mismatch should be named up front.